**The chart in my Claude deck came from our CRM, so it'll refresh itself when the numbers change, won't it?**

It won't. A chart in Claude Slides shows the data as it stood when Claude built it, even if that data came from a connected tool such as a CRM. When the numbers change, ask Claude to update the chart. Creating a chart in the first place is a matter of telling Claude what data to show, or naming the file or connected tool where it lives; Claude then draws the chart on the slide. Before reusing a deck, check whether its charts need that update.